**What is the PHP LSP plugin in the Claude marketplace?**

PHP LSP is a plugin that connects Claude Code to Intelephense, which the plugin's marketplace listing describes as a high-performance PHP language server. The listing sums the plugin up as "PHP language server (Intelephense) for code intelligence." In practice, code intelligence here means features such as code completion, go to definition and real-time diagnostics for `.php` files. Intelephense is the language server itself, and PHP LSP is the piece that integrates it into Claude Code. Because of that split, Intelephense has to be installed globally on its own for the plugin to work.